A webhook handler for Claude Managed Agents that compares against `session.status_idle` will miss the idle notification, because that string belongs to the SSE event stream. The webhook spelling is `session.status_idled`. Outcome grading shows the same split: the stream says `span.outcome_evaluation_end`, and the webhook says `session.outcome_evaluation_ended`. Code that consumes both channels therefore needs two sets of constants, since webhook `data.type` values and SSE event types are two distinct namespaces.